**How to fill in a `.env` file for a Zoom Meeting SDK app**

These steps follow the environment-variables reference in the meeting-sdk skill of the Zoom plugin, which sits in the partner-built folder of Anthropic's knowledge-work-plugins GitHub repository. The reference lists six standard keys, shown here as an empty template:

```
ZOOM_SDK_KEY=
ZOOM_SDK_SECRET=
ZOOM_MEETING_NUMBER=
ZOOM_MEETING_PASSWORD=
ZOOM_ROLE=
ZOOM_ZAK=
```

1. **Copy the two app credentials.** Go to Zoom Marketplace -> Meeting SDK app -> App Credentials. Put the signature issuer identity in `ZOOM_SDK_KEY` and the signature generation secret in `ZOOM_SDK_SECRET`. Both are required, and the secret must never be exposed in frontend or mobile clients.

2. **Fill in the meeting details that your flow needs.** `ZOOM_MEETING_NUMBER` names the meeting to join or start. The passcode goes in `ZOOM_MEETING_PASSWORD`, which is conditional rather than always required; take it from the meeting invite details or from the Meetings API.

3. **Let your app logic decide `ZOOM_ROLE`.** This conditional key is the signature role.

4. **Generate a host token only for host flows.** `ZOOM_ZAK` authorizes the host in start flows. Unlike the app credentials, it is not copied from Zoom Marketplace: you generate it via the Zoom REST API user token endpoint. Outside host flows the key is not needed.